Mei maintains a repository-summary agent that five teammates run on their own laptops. Each person has personal and project-level configuration on their machine, and she wants the agent to use only the servers written in her script. Her workaround has been asking everyone to move their configuration aside before a run.

One option in the Claude Agent SDK for Python replaces that routine. Setting `setting_sources=[]` in `ClaudeAgentOptions` makes the agent load no user or project settings, so the only MCP (Model Context Protocol) servers in use are those configured in the code:

```python
options = ClaudeAgentOptions(
    model="claude-opus-5-5",
    mcp_servers=git_mcp,  # dictionary defining the Git MCP server
    allowed_tools=["mcp__git"],
    setting_sources=[],
)
```

With the empty list in place, the agent's servers come from the `git_mcp` dictionary that Mei passes to `mcp_servers`. The Claude Cookbook's Git and GitHub examples both set the option this way.